**What exactly is "extended thinking" on Claude Platform these days? I last used it a while ago as the standard way to make Claude reason.**

Its status has changed: extended thinking is now deprecated. It is a setting for earlier models, such as Claude Opus 4.5 and Claude Haiku 4.5, that fixes a thinking budget with `budget_tokens` where adaptive thinking isn't available. The API reference describes its request fields as `thinking_config_enabled` on `messages`.

On the response side there is nothing separate to learn, since its blocks, display, streaming, and billing follow the same rules as adaptive thinking. The migration path is to move requests that set `budget_tokens` to adaptive thinking and effort, on models that support them, such as Claude Sonnet 4.6.